Banks, hospitals, telecom companies and manufacturers were the four kinds of customer whose solutions would have Claude brought into them, according to an Oct 21, 2026 article among Anthropic's enterprise announcements. The provider of those solutions had entered the Claude Partner Network with Global Premier partner status, and the company was HCLTech.